**Setting `remoteFileDownloads` in an MDM profile**

`remoteFileDownloads` controls SSH and WSL file downloads in Code for Claude Desktop on 3P, and placing it in an MDM profile calls for care. Update all devices first, because older versions can lose settings. If MDM sets the connection keys, put this key beside them; on Windows and macOS, machine policy hides per-user policy. When the key stands alone or beside app-behavior keys, the MDM value wins over the Admin Console. In other cases a bootstrap server or console that omits the key wins.